**Q: A colleague told me few-shot examples are a guaranteed fix for Claude's image-reading mistakes. True?**

Your colleague is overstating it. Few-shot prompting, meaning solved example images placed before the real one in a Claude Messages API request, can teach Claude how to read a visual input, but it doesn't always work. The Claude Cookbook's vision notebook (published May 8, 2024, model set to `claude-opus-5-5`) demonstrates a success: two labeled speedometer images, at 70 and 100 miles per hour, corrected a reading from 140 kilometers/hour to 140 miles per hour. Right after that result, the notebook warns that the technique can fail and says it is still worth trying on your use case.